**Q: Our `tools/call` requests get a 400 even though the tool name is right there in the JSON body. We send `Mcp-Method` but nothing else. What's wrong?**

Your requests lack the `Mcp-Name` header. Under MCP SEP-2243 (created 2026-02-04), POST requests on the Streamable HTTP transport mirror `params.name` or `params.uri` into `Mcp-Name` for `tools/call`, `resources/read` and `prompts/get`. If the body contains `"params": {"name": "foo"}` and the header is absent, the server MUST reject the request with HTTP 400 and the `HeaderMismatch` error code: `-32001` in the SEP, `-32020` in the current MCP specification. An intermediary MAY also reject it with a 400 status code. Send both headers:

```
Mcp-Method: tools/call
Mcp-Name: foo
```